`ExpiresInSeconds` commits a Claude Files API upload to a fixed lifetime. C# code sets the property on `FileUploadParams` when it calls `client.Files.Upload` (Anthropic C# SDK 12.41.0 or later, no beta header), and the value can't be changed afterward. Once the file has expired, any message that references it fails. The number therefore has to reach past the last message that will use the file.

```csharp
FileMetadata manual = await client.Files.Upload(new FileUploadParams
{
    File = new BinaryContent
    {
        Stream = File.OpenRead("manual.pdf"),
        FileName = "manual.pdf",
        ContentType = new("application/pdf"),
    },
    ExpiresInSeconds = 2592000, // 30 days
});
```